**How do I rank our Claude plugins by popularity?**

Use the **Sort** control and pick **Most users**. You'll find it in **Organization settings** for a Claude Team or Enterprise organization, on the **Inventory** tab of the **Plugins & skills** page, or on the **Plugins** page if your settings show a **Library** group. With **Most users** selected, the organization's most-used plugins and skills appear first in the list. The **Users (30d)** column on the same list shows how many distinct people used each item in the last 30 days, and a dash there means no data for that item.